In the configuration interaction audit of the Claude Security plugin for Claude Code, a candidate option combination is called unproven when its trace cannot be completed. The trace in question runs from configuration load through normalization to the decision point that shows the effect. Claude keeps an unproven candidate out of every claim and every count, and lists it separately together with what blocked the trace.